**Q: There's a sensitive file in one of our Claude organization's plugins, but I can't delete the plugin until next week. Is there a stopgap?**

Set the plugin's availability to **Not available** for everyone, in **Organization settings** of your Team or Enterprise organization. Include Enterprise groups that have their own setting for it, and do the same for any outer plugin whose folder contains or once contained this plugin's folder.

This hides the plugin from members but deletes nothing, so you still need to delete it and add it again to remove the file. A plugin that an admin added in Claude Tag can also still load when Claude works in a Slack channel. If the file contained a password or key, change it first, since people may already have a copy.